**Handing sessions to a fresh runner at a set time**

A runner in a Claude Code self-hosted environment (public beta for Team and Enterprise) can wind itself down at a chosen moment. It accepts no further work, lets go of every active session, and exits with code 0 once none remain. Users pick up on a fresh runner with their next message, because the release follows the same path as the `--release-idle-session-min` flag. The moment is set with `--retire-at <epoch-seconds>`.